A tidy-minded engineer at a boat-charter marketplace stores signed checkpoints of the Access Transparency transparency log (beta) in a shared folder, mixed with those of a sister organization. He passes one to `axt-verify` with `--from` and gets exit status `1`.

Two checks on supplied checkpoint files can produce that verification failure. A file passed with `--from` fails when its signature does not verify under the ECDSA key built into the installed `axt-verify` release. A file passed with either `--from` or `--from-trusted` fails when its origin is not his organization's. The origin is the checkpoint's first line, `axt.anthropic.com/<your organization UUID>`, and `axt-verify` derives the expected value from `--org`.

Given the mixed folder, he reads the file's first line and compares it with his UUID from the Claude Console. Archives signed before a key rotation are a separate case, covered by Anthropic's guidance on keeping a checkpoint archive.